`allowUnixSockets` is a macOS-only network option in the Python Agent SDK's sandbox settings that lists Unix socket paths processes can access. It can grant access to system services that reach outside the sandbox. Allowing `/var/run/docker.sock`, for example, effectively grants full host system access through the Docker API and bypasses sandbox isolation. Allow only Unix sockets that are strictly necessary, and understand the security implications of each one.